A developer at a property firm is writing a script that summarizes the opening request each Claude Managed Agents session receives, and she needs to know which kinds of material the request can contain. The Anthropic Terraform provider's `anthropic_beta_deployments` data source answers this at `items.initial_events.user_message.content`, an array of content blocks for the user message.

There are three nested block types: `document`, `image` and `text`. A `document` block has `context`, `source` and `title`, an `image` block has `source`, and a `text` block has a `text` string with the text content. The message is one of the `initial_events`, the events sent to each session immediately after creation, and it is read-only in the data source. Her script needs a branch for each of the three types, whereas `system_message.content` is text-only.